To verify that incoming OpenTelemetry spans come from an organization on Claude Platform on AWS, have the receiving OTLP endpoint check a request header that is set on the telemetry destination, such as `authorization`. An IP allowlist is the wrong tool on this platform. It depends on stable origins, and on Claude Platform on AWS the source addresses of span deliveries can change.